**Case study: one JVM, three routes to the Claude API**

A reporting service written in Java reaches the Claude API in three ways, and its team audits how OpenTelemetry tracing treats each route.

*Route one* is the report generator, which uses an Anthropic Java SDK client built with `fromEnv()`. Its tracing can be configured by environment variables and by three JVM system properties: `anthropic.openTelemetry`, `anthropic.openTelemetryTracesContentMode` and `anthropic.openTelemetryTracesMaxContentBytes`. The audit finds the content mode set in both places, once in the environment and once as `anthropic.openTelemetryTracesContentMode`. The property's value is the one in force, as system properties outrank the environment.

*Route two* is a scratch tool whose calls the team has no wish to see in traces. Since the SDK turns OpenTelemetry off for an individual client, the tool gets its own, and the report generator stays traced:

```java
var quietClient = AnthropicOkHttpClient.builder().fromEnv().openTelemetry(false).build();
```

*Route three* is an older module that sends raw HTTP requests and does not use the SDK. To join the API spans to the service's traces, the module must copy the trace context of the active span (the span that is current when the request is prepared) into the request headers. The team adds one statement where the module prepares its `HttpRequest.Builder`, named `requestBuilder`:

```java
W3CTraceContextPropagator.getInstance()
    .inject(Context.current(), requestBuilder, HttpRequest.Builder::header);
```

The same injection applies to any client other than the Anthropic SDK.